**Thousands of module errors from cyclic imports**

Thousands of Rust module errors appeared during the Bun port once cyclic imports, which Zig's lazy compilation had tolerated, were fixed. Jarred Sumner responded by changing the loop, adding logic that classified each case as delete, move, or restructure the boundary. Anthropic's July 16, 2026 article on Claude Code migrations uses this to show that reviewing the error list helps catch systemic issues. The list came from an orchestrator script making one compiler pass over the entire workspace, after which parallel "fixer agents" under adversarial review addressed it before each rebuild in step 4, the compile step.